**Google Cloud shows up twice as a way to run Claude, and I'm lost. Which one covers interleaved thinking in Managed Agents?**

The Anthropic-managed one. Claude Models on Google Cloud (Anthropic managed) lists interleaved thinking for both the Messages API and Managed Agents. Claude Models on Google Cloud (Google managed) lists it for the Messages API and nothing else.

Interleaved thinking is the reasoning Claude does after a tool returns and before its next call. It is part of adaptive thinking: on by default in the Messages API, and always on in Managed Agents, which sets adaptive thinking itself. If your project is on the Google-managed option, the Messages API is the listed route to the feature, for example with Claude Opus 5.5 or Claude Sonnet 5.